**`https://bedrock.$AWS_REGION.amazonaws.com` as the host for memory store retrieval**

`https://bedrock.$AWS_REGION.amazonaws.com` is the regional host that Anthropic's example request calls to retrieve a Managed Agents memory store, a named container for agent memories, on Amazon Bedrock. The shell variable `$AWS_REGION` supplies the AWS region. The path of this beta endpoint follows the host as `/anthropic/v1/memory_stores/$MEMORY_STORE_ID`, where `$MEMORY_STORE_ID` holds the store's `memstore_` ID.

```
https://bedrock.$AWS_REGION.amazonaws.com/anthropic/v1/memory_stores/$MEMORY_STORE_ID
```